**MCP tasks in the Claude Code terminal**

MCP tasks are tool calls that an MCP server runs as a task, and Claude Code 2.1.319 added support for them in the terminal. When a server handles a call this way, Claude Code moves it to the background right away and tells Claude the result when it finishes. The same release added the `CLAUDE_CODE_DISABLE_MCP_TASK_BACKGROUND` environment variable, which makes Claude Code wait for the task inside its tool call instead.